**One-line-per-field prompting with Claude citations**

One-line-per-field prompting is the way to extract structured data from a document with a citation for each value in the Claude API. Structured outputs cannot be used with citations, so the prompt requests plain lines and the application's code parses them. For a citation-enabled plain text document reading "The grass is green. The sky is blue.", sent to `claude-opus-5-6`, this prompt serves as the question:

```text
Extract these fields from the document: grass_color, sky_color.
Answer with one line per field in the form "field: value", and cite the document for each line. After the colon, write only the value, with no explanation or quotation.
```